A superintendent preparing a budget request wants to cite what other districts have said after adopting an AI assistant for teachers.

Anthropic's case study on MagicSchool, a Claude-powered AI copilot for educators and students, offers two district reports. Aurora Public Schools in Colorado reported significant advancements in state performance ratings, and the schools showing the greatest improvements had high concentrations of MagicSchool users. Separately, a large district partner in South Carolina declared MagicSchool "the single most powerful tool that's ever been launched in our district."

The case study connects improved student outcomes to the time the platform saves teachers. Founder Adeel Khan explains, "When teachers get their time back, we trust teachers to repurpose it effectively," for example by calling a family about a struggling student. The superintendent attributes the Aurora result to the district's report as relayed in the case study.